After a merger, Ingrid has about 200 duplicate Claude add-ons to remove from her Claude Enterprise organization. Meanwhile, a colleague's job is creating and updating other add-ons through the same API. She planned to fire off all of her removals in one burst.

The Plugins API's Delete Plugin endpoint, `DELETE /v1/organizations/plugins/{plugin_id}`, has a rate limit of 60 requests per minute per organization. That allowance is not reserved for deletions: it is shared by all Plugins API requests that create, change, or delete something. Her colleague's writes and her deletions draw from the same 60. Even with the whole allowance to herself, 200 deletions would not fit in three minutes, so Ingrid should pace her loop below 60 calls per minute and leave room for the other job, or run at a time when it is idle.